Guessing a skill's Terraform type from the names around it gives the wrong answer. A Managed Agents configuration for the beta Anthropic provider declares its agent as `anthropic_beta_agent`, its environment as `anthropic_beta_environment` and a deployment as `anthropic_beta_deployment`. Vaults and their credentials are `anthropic_beta_vault` and `anthropic_beta_vault_credential`, and memory uses `anthropic_beta_memory_store` and `anthropic_beta_memory`. The skill has no `beta` in its name and is declared as `anthropic_skill`.